Jonas wanted to contact whoever runs a Model Context Protocol (MCP) discussion group on a topic he cares about. He searched the group's page for a "Lead", found only two people under a different title, and assumed the group had nobody in charge.

The title depends on the kind of group. Under SEP-2149, the MCP governance proposal created on 2025-01-15 and now Final, each group has one or more Leads, and in Interest Groups those Leads are called Facilitators. Interest Groups are the ones built around discussion and knowledge-sharing; Working Groups, which produce proposals, implementations and code, use the word Lead. Jonas should therefore write to the Facilitators, and finding two is normal because a group may have more than one. SEP-2149 documents the design as accepted, while the current MCP specification and changelog remain authoritative.